**Q: A streamed Claude response was refused halfway. The credit token needs "the same request body", so do I lose the partial output when I retry?**

Not necessarily. When you redeem a `fallback_credit_token` (the code from a refusal's `stop_details` that bills the retry's cache creation for the warm prefix at the cache-read rate) in the beta Claude Messages API, you may extend the original body by one appended `assistant` message. Its content is the partial text, with trailing whitespace stripped from the final text block, plus the paired server-tool blocks streamed before the refusal.

```json
[
  {"role": "user", "content": "<original prompt, unchanged>"},
  {"role": "assistant", "content": "<partial text, no trailing whitespace>"}
]
```

This appended-assistant form isn't available for requests that set `output_format` or force `tool_choice`.